**Using `events.list()` to judge custom tool calls in Claude Managed Agents**

`events.list()` returns a Claude Managed Agents session's events, and two rules apply when a client uses them to decide whether to run a custom tool. First, treat a `user.tool_confirmation` as valid only when it has a `processed_at`. Second, skip any call that closed before you ran it. The history shows a closed call in either of two ways: there is a result that your client didn't send, or the call's thread has ended.